**After uploading to Claude's Files API from Ruby, which value do I hold on to: the filename, the path, or something else?**

Keep the ID. `client.files.upload` in the Anthropic Ruby SDK returns an object with an `id`, and that value is how a Messages API request points at the uploaded file. If you assigned the result to `file`, read `file.id` and pass it as `file_id` in the `source` of a content block:

```ruby
require "pathname"

file = client.files.upload(
  file: Anthropic::FilePart.new(Pathname("report.pdf"), content_type: "application/pdf")
)

block = { type: "document", source: { type: "file", file_id: file.id } }
```

That block goes into the user message's `content` array in `client.messages.create`. Note the two names: the attribute on the returned object is `id`, while the request field is `file_id`. Using `client.files` with no beta header needs SDK 1.64.0 or later.